Four people on a small robotics team hold their AWS access in four different forms. One has profiles saved on disk, another was handed a key meant just for Bedrock, a third has a key ID with its secret, and the last works in a shell where credentials are already loaded. They wonder whether they must agree on one form before using Claude Code through Amazon Bedrock.

They don't have to. The Amazon Bedrock wizard in Claude Code asks how you authenticate to AWS and offers four choices:

* an AWS profile that it detects in the `~/.aws` directory
* an Amazon Bedrock API key
* an access key and secret
* credentials already present in the environment

Each teammate opens the wizard, either by running `claude` and selecting **3rd-party platform** then **Amazon Bedrock** at the login prompt, or with `/setup-bedrock` when already signed in, and picks the matching option.